**How to start a Claude Cowork session**

In Claude Cowork, you give Claude a task and it carries that task through to completion, working across your files, calendar, email, messaging app, the web and the other tools you connect. These steps reflect Anthropic's announcement of July 7, 2026.

1. **Check whether the beta has reached your plan.** Anthropic said beta access on mobile and web would roll out over several weeks after July 7, 2026. Max users came first, with more plans to follow.

2. **Open Cowork on the device you have.**
   - On the web, start a Cowork session from the home screen at claude.ai.
   - On mobile, open the Claude app for iOS or Android and choose Cowork from the sidebar.
   - For the full experience, download the Claude desktop app.

3. **Use desktop if the task involves local material.** The desktop app is the full Cowork experience, and there Claude can also use your local files and your browser. If you couldn't install a desktop app before, the web and mobile versions now let you use Cowork too. The Help Center lists what is available on each surface.

4. **Choose a first task.** Anthropic suggests starting with something already on your plate. Point Claude at the folder, the thread or the half-finished deck, and describe what done looks like.